Progressive disclosure is the staged way Claude loads Skills, which are folders of instructions, scripts and resources. Anthropic's "Skills explained" guide (March 5, 2026) says that on encountering a task, Claude scans the available Skills for relevant matches. Metadata loads first, at ~100 tokens, giving just enough information for Claude to know when a Skill is relevant. Full instructions, at <5k tokens, load when needed. Bundled files or scripts load only as required.